**How do I add Claude to my .NET project? Which package is the official one?**

The official Anthropic SDK for C# is the package named `Anthropic`. From your project directory, run:

```bash
dotnet add package Anthropic
```

The class you use to call the Claude API is `AnthropicClient`, which lives in the `Anthropic` namespace. Import that namespace and create a client:

```csharp
using Anthropic;

AnthropicClient client = new();
```

If you have no project yet, the standard sequence is `dotnet new console`, then `dotnet add package Anthropic`, then edit `Program.cs`, then `dotnet run`. The first two steps give you the `.csproj` file and the package reference.